Before session learnings can be written down, Claude has to know which memory files a project contains. One line of shell handles the search, matching both `CLAUDE.md` and `.claude.local.md` and capping the listing at 20 lines:

```bash
find . -name "CLAUDE.md" -o -name ".claude.local.md" 2>/dev/null | head -20
```

The line comes from Step 2, Find CLAUDE.md Files, of the `/revise-claude-md` command in the claude-md-management plugin, published in Anthropic's claude-plugins-official GitHub repository.